Being able to use a feature in Claude Code or Cowork doesn't show that protected health information (PHI) may go into it. In Claude Enterprise, the HIPAA configuration is the organization setting that brings local Claude Code and Cowork sessions under the Business Associate Agreement (BAA) with Anthropic, yet some features stay usable outside that agreement after it is applied. Whether a feature works and whether the BAA applies are answered separately, and the only mark that permits processing PHI is Covered.